A Java developer on a library-lending system added one Anthropic dependency and now wants `VertexBackend`, the class for calling Claude through Google's Agent Platform. A teammate building the overdue-notice worker in Go is at the same step. Both need a second package.

For Claude Models on Google Cloud (Google managed), Java takes two dependencies. In Gradle:

```kotlin
implementation("com.anthropic:anthropic-java:3.27.0")
implementation("com.anthropic:anthropic-java-vertex:3.27.0")
```

Maven uses the same coordinates: group `com.anthropic`, artifacts `anthropic-java` and `anthropic-java-vertex`, version `3.27.0` for each.

Go likewise takes two commands:

```bash
go get github.com/anthropics/anthropic-sdk-go/v2
go get github.com/anthropics/anthropic-sdk-go/v2/vertex
```

With both installed, the Go worker connects through `vertex.WithGoogleAuth()` and the Java service through `VertexBackend`. In each language, the pair is installed together, so one half alone is an incomplete setup.